A florist with no programming background builds her shop's ordering app by describing changes to an AI app builder. She has watched tools loop on the same failed fix and wonders whether a newer model would get through her edits faster without cutting corners.

Lovable, in a testimonial on the Claude Platform page, said that for its builders Claude Opus 5.5 means faster builds with the same quality, whether starting from scratch or working on a live app. Lovable's explanation was behavioral: Opus 5.5 gathers context once, makes fewer and more complete edits, and doesn't get stuck retrying. According to Lovable, it finishes in a third to half fewer steps and uses significantly fewer tokens along the way. Since her app is already live, the claim covers her case, though the figures are Lovable's.